**One call seen twice after a reconnect**

A subagent's call can appear both on the subagent's thread and on the primary thread, because the primary thread also lists its subagents' calls. In Claude Managed Agents (beta), a client that reconnects to an async-tools session removes such duplicates so that each call has one entry. The calls worth collecting in the first place are custom tool calls and any call marked `ask` in `evaluated_permission`, which Java and PHP spell `evaluatedPermission` and C# and Go spell `EvaluatedPermission`.